**The launch preview for `server.json` imports**

The launch preview appears in the MCP Inspector when an MCP Registry `server.json` is imported, and it comes before anything is saved. It lists the exact command the Inspector will run and the value of every environment variable being set. Variables that change what the command runs, `NODE_OPTIONS` and `npm_config_registry` among them, are flagged as runtime control. The server cannot be added until the user confirms those flagged variables.